For a Claude Code plugin that needs a tool added or taken away for the model and for all agents alike, release 2.1.323 provides that scope. Since then, additions and removals made by the plugin's hook take effect for the model together with each agent. The hook in question is named `tool.list`.